**Shrinking history without silently losing it**

An agent that clears its history still needs four things: the events so far, the user's request, the finished work and the point at which to pick up. Writing these into a summary first, rather than silently dropping old images, retains them. Holding on to a handful of the latest screenshots gives the agent a view of the present screen as well. Anthropic's "Best practices for computer and browser use with Claude" (May 13, 2026) calls this method LLM-based compaction.